Picture a Claude API conversation that has picked up instructions and tool changes along the way and must now visit a model that refuses mid-conversation system messages. Those instructions and tools still need to reach it, so they go into the request's top-level `system` and `tools` fields. Nothing is deleted from storage, because a later model that supports these messages should receive the complete record. The only thing filtered out, and only for the model that cannot take it, is each message with `role: "system"`.